**Decision guide: uncertain calls in support triage**

Some support tickets do not fall neatly into one category or priority. The ticket-triage skill in Anthropic's customer-support plugin gives a rule for each of three such situations. Its priorities run from P1 (Critical) to P4 (Low), and each carries an SLA (service-level agreement) expectation, such as a response within 1 hour for P1.

**The symptom suggests one category and the cause suggests another.** Choose by root cause. The skill's best practices say to categorize by root cause, not just by the symptom described. A login failure caused by a bug is filed as Bug even though it looks like an Account matter. When the category remains in doubt, the skill's tips lean toward Bug, on the reasoning that investigating is better than dismissing.

**The ticket could fit either of two priorities.** Err on the side of the higher one. The skill's reason is that "it's easier to de-escalate than to recover from a missed SLA." A ticket between P2 (High) and P3 (Medium) shows what is at stake: P2 expects a response within 4 hours, while P3 allows 1 business day.

**The ticket is minor, but the same issue keeps appearing.** Flag the pattern and escalate it. The skill advises this even if the individual tickets are low priority, so a repeated issue is raised as a whole rather than left as separate small tickets. A related escalation trigger says to bump priority up automatically when multiple customers report the same issue.